**Stubbing `$.store` with a Map**

`$.store` can be replaced by a `Map` in a Claude Code mod test written in TypeScript. The test registers stubs, which are functions that answer events in Claude Code's place, for `store.get` and `store.set`. The first returns the Map's entry for `e.key` as `value`. The second writes `e.value` and returns `{ value: undefined }`. The test then reads the Map to see what the mod saved.

```typescript
const saved = new Map<string, unknown>()
on('store.get', ($, e) => ({ value: saved.get(e.key) }))
on('store.set', ($, e) => {
  saved.set(e.key, e.value)
  return { value: undefined }
})

// After exercising the mod
expect(saved.get('count')).toBe(2)
```